**Q: I'm an Admin on our Team plan, so I figured I could add an API key to the shared Claude Code cloud environment as a network secret. Can I?**

Not yourself. On Team and Enterprise plans, anyone with the Admin or User role in the claude.ai organization has to ask an Owner to add a network secret (a key that Anthropic's agent proxy attaches to requests) to a shared environment.

The Owner adds and deletes those secrets from admin settings at claude.ai/admin-settings: go to the **Cloud environments** page, open the shared environment for editing, and select its **Network secrets** row.

You can still add secrets to your own environment. With the Admin or User role, the **Add secret** button there opens a shorter form.